To receive events and answer them, a Claude Code channel needs an MCP server object, a stdio connection to Claude Code, and handlers that list and run a reply tool. In TypeScript these pieces all come from `@modelcontextprotocol/sdk`. The server object is `Server`, from `@modelcontextprotocol/sdk/server/index.js`. The stdio connection is `StdioServerTransport`, from `@modelcontextprotocol/sdk/server/stdio.js`. The tool handlers are registered with `ListToolsRequestSchema` and `CallToolRequestSchema`, both from `@modelcontextprotocol/sdk/types.js`. A two-way webhook receiver named `webhook.ts` imports exactly these and marks itself as a Bun script with its first line:

```ts
#!/usr/bin/env bun
```

The channels feature is a research preview that Team and Enterprise organizations have to turn on explicitly.